"Manage linked accounts" opens the list of banks you have connected to Personal Finance, Claude's beta feature for viewing your bank, credit card, loan and investment accounts (Pro, Max and Ultra plans, US only). On the web and in Claude Desktop, go to the Personal Finance page, click the three-dot menu ("...") at the top, and choose "Manage linked accounts." Claude for iOS and Claude for Android use a different route to the same list: tap the gear icon.